**What has to go into 7.1 of the NIH/FDA protocol template that ships with the clinical-trial-protocol skill?**

Section 7.1, Discontinuation of Study Intervention, first asks for the criteria for stopping the intervention, with halting rules as an example. Those criteria include any monitoring tests and their associated clinical decision points. Next come the reasons for temporary discontinuation, such as the type and quantity of adverse events, with the length of time clearly stated if applicable. The author also describes the data to be collected when the intervention is discontinued. Finally, Section 7.1 asks for the approaches to restarting administration of the intervention or rechallenging with it.